**Q: We've used EasyPost for years, and lost parcels eat a lot of my week. Does the Claude plugin have anything for insurance, claims or getting money back?**

It does. The EasyPost plugin in the Claude marketplace lists eight tools in this area. Insurance is covered by `insure_shipment` and `insurances`. Claims have the largest group: `claims`, `create_claim`, `cancel_claim`, `create_claim_message` and `list_claim_messages`. Refunds have one tool, `create_refund`. You can ask Claude in conversation to add insurance coverage or check a claim. Adding insurance charges the payment method on your EasyPost account, and the plugin's listing says Claude shows the carrier, service and price and asks you to confirm before that happens.